# Troubleshooting Claude Code hooks: four surprises

**My `Stop` hook didn't run when I interrupted Claude.**
`Stop` is tied to Claude finishing a response, and it fires every time that happens. User interrupts don't count, so register a hook on `Interrupt` to handle them. If the turn ended in an API error, Claude Code fired `StopFailure` and not `Stop`.

**My cleanup hook on `SessionEnd` runs out of time.**
All `SessionEnd` hooks, of any type, draw on one shared budget of 1.5 seconds. Set a longer `timeout`, in seconds, on the hook in your settings, and Claude Code raises the budget to that value. The increase stops at 60 seconds.

**A tool call is denied in my `-p` run, and nobody was asked.**
When a `-p` run has no permission host and isn't in `dontAsk` mode, a call that would normally prompt you is denied unless something approves it. A `PermissionRequest` hook is one thing that can give that approval. It fires at the moment Claude Code is about to ask you for permission.

**Two hooks rewrite a command, and only one change shows up.**
A `PreToolUse` hook can return `updatedInput` to rewrite the input of a tool. If several hooks do so for the same call, Claude Code doesn't merge their rewrites, and it gives no guarantee about which one the tool runs with. Arrange the hooks so that at most one of them rewrites a given tool's input.